**`skill_id: "docx"` for Word documents**

`docx` names the Word Agent Skill, an Anthropic-managed Skill for creating and editing documents through the Claude Messages API. It goes in the `skills` array of `container`, and the request must enable code execution as well. In the Python SDK, with `client` already initialized, a report request to `claude-opus-5-6` looks like this:

```python
response = client.messages.create(
    model="claude-opus-5-6",
    max_tokens=16000,
    container={
        "skills": [{"type": "anthropic", "skill_id": "docx", "version": "latest"}]
    },
    messages=[
        {
            "role": "user",
            "content": "Write a 2-page report on the benefits of renewable energy",
        }
    ],
    tools=[{"type": "code_execution_20260521", "name": "code_execution"}],
)
```